A graduate student in organizational design is writing about companies with few layers of management. His open question is what happens when everyone is invited to shape the product but only some people can code.

Gumroad, a remote-first e-commerce platform for digital creators, faced that gap, according to Anthropic's case study on the company. Founder and CEO Sahil Lavingia said: "We've pioneered a unique model where team members, including customer support staff, contribute to product development." The case study says this flat structure fostered innovation but also created a need for tools that help non-technical staff contribute to technical tasks. Gumroad met the need with Claude, choosing Claude 3.5 Sonnet for coding tasks, and its support staff then took on work that had previously required engineering intervention.